**Controlling RevenueCat resources within a development workflow**

Projects, apps, products, entitlements, offerings, and webhooks in a RevenueCat in-app purchase backend can all be handled while a developer keeps working in Claude Code. The Claude marketplace listing that makes this claim describes the access as "full control" and attributes it to an OAuth connection to the RevenueCat MCP server. That OAuth connection is made by the RevenueCat plugin for Claude Code.